**Two different limits of two: Group HD in Zoom Meetings and 720p streams in the Zoom Video SDK**

The HD video resolution guide in the partner-built Zoom plugin for Claude (anthropics/knowledge-work-plugins repository) mentions the number 2 for two separate products, and the limits count different things.

Group HD belongs to Zoom Meetings, the meetings product, and not to the SDK. Its limit counts participants with video on. The guide sets out these requirements:

| Requirement | 720p | 1080p |
|---|---|---|
| Max video participants | 2 | 2 |
| Full-screen mode | Required | Required |
| Active speaker mode | Required | Required |
| CPU | Minimum specs | i7 Quad Core+ |
| Bandwidth | 1.5 Mbps | 3.0 Mbps |
| Mobile support | No | No |

Only CPU and bandwidth differ between the two resolutions. Once a third participant turns video on, quality reverts to standard definition.

The Zoom Video SDK's limit counts concurrent 720p streams, with a maximum of 2, and attempting a third results in `Errors_Wrong_Usage`. The guide has the application track the count and lower the quality of further 720p requests itself:

```javascript
const MAX_720P_STREAMS = 2;
let current720pCount = 0;

async function subscribeToVideo(userId, preferredQuality) {
  let quality = preferredQuality;
  
  if (quality === VideoQuality.Video_720P) {
    if (current720pCount >= MAX_720P_STREAMS) {
      console.warn('Max 720p streams reached, using 360p');
      quality = VideoQuality.Video_360P;
    } else {
      current720pCount++;
    }
  }
  
  await stream.attachVideo(userId, quality);
}
```

With two 720p streams in use, the next 720p request becomes `VideoQuality.Video_360P` before `stream.attachVideo(userId, quality)` runs.